A tenant-help chatbot streams answers from TypeScript, and a PHP admin panel drafts notices. The team currently searches raw logs to learn when Claude declined and a backup model was or wasn't used.

The client-side refusal fallback middleware (beta) has one callback for each of these two SDKs. In TypeScript, `onError` runs when a streamed refusal reaches application code. Its `kind` gives the reason: `no_credit_token`, `chain_exhausted` or `request_failed`. Left unset, it logs the error.

In PHP, `onFallback` runs earlier in the process, before each retry. It receives three things: the refused message, the fallback entry about to be applied and that entry's index. It has no default.

The callbacks aren't interchangeable. `onError` exists only in TypeScript and `onFallback` only in PHP, so the chatbot can report unresolved streamed refusals while the panel can record each attempted switch.